Competitive intensity, regulatory changes, technology disruption and market saturation are threats that arise from a company's industry or market. Others arise from the company itself: whether management can deliver (execution risk), concentration among top customers or in certain geographies, dependency on a key person, obsolescence of its product or technology, and, where recent M&A has occurred, integration risk. These two lists are the industry/market and company-specific categories in Step 6 of Task 1 (Company Research), part of the initiating-coverage skill in Anthropic's financial-services GitHub repository.